**A 24-hour deadline for a male participant's partner's pregnancy**

Twenty-four hours is the limit for notifying the trial sponsor when the partner of a male participant becomes pregnant during a study. The participant is required to report it, and follow-up continues until the pregnancy's outcome. Joining a pregnancy registry, by contrast, is a voluntary choice: if the intervention has such a registry, participants get information on it and encouragement to join. Both rules appear in protocol Section 8.3.9 as drafted by the clinical-trial-protocol skill in Anthropic's anthropics/life-sciences repository.